**Q: Uploading a file to Zoom video management and listing all videos: that's one scope, `video_mgmt_videos`, with read and write, correct?**

No, those two tasks use separate scope families. In the classic OAuth scopes reference of the Zoom plugin for Claude (Anthropic's knowledge-work-plugins repository), uploading is handled by `video_mgmt_file:write` and `video_mgmt_file:write:admin`, each tied to a single API, Upload file for video management. Listing is handled by `video_mgmt_videos:read` and `video_mgmt_videos:read:admin`, described as "View videos information", each also tied to a single API, List all videos. The reference shows no write scope for `video_mgmt_videos` and no read scope for `video_mgmt_file`, so an app that uploads files and lists all videos draws on one scope from each family.